Steering a geospatial research project from Claude involves several actions: starting a project for a county, sending follow-up requests, checking progress, and reviewing the layers and views of existing projects. While a run is under way, the user may also reply to the research agent's questions and give approval for larger steps. All of these actions are available through the MAIA connector, according to MAIA's listing in the Claude marketplace. MAIA researches questions about places in the United States.